**An intern needs API access to one of our workspaces, and we run Claude Models on Google Cloud (Anthropic managed). Should I give him Workspace User or Workspace Developer?**

Neither applies there. On Claude Models on Google Cloud (Anthropic managed), you don't assign workspace members or workspace roles, even in the Claude Console. Who can call the API in a workspace is controlled by the cloud provider's identity and access management (IAM). On Google Cloud you grant IAM roles on the project, so the intern's role will apply to every workspace in that project.

Claude Platform on AWS follows the same principle: no members or workspace roles are assigned, in the Console or elsewhere, and IAM controls who may call the API in a workspace.